**I only saved the agent ID, not the version. Can I still look up which version my agent in Claude Managed Agents is on?**

Yes. Fetch the agent and read `.version` from the response, which is its current latest version:

```http
GET /v1/agents/agent_abc123
```

In the future you can skip this lookup, because `agents.create()` and `agents.update()` both return `version` in their responses. Store that number alongside `agent_id` when you receive it. With both values saved, you can pin a session to that exact configuration by passing `{type: "agent", id, version: N}` as the session's agent, where `N` is the stored number.